**Troubleshooting: denying spend limit increase requests (Claude API, beta organization API)**

These entries cover POST `/v1/organizations/spend_limit_increase_requests/{spend_limit_increase_request_id}/deny`, the endpoint that denies a pending spend limit increase request. The path parameter is the request's string ID.

*The call returns HTTP 400.* One known cause is that the request was approved before your denial arrived. Denying an already-`approved` request returns 400. A request that is already `denied` does not cause this error, because the endpoint is idempotent for that status.

*You are unsure whether an earlier denial went through.* Send the call again. Repeating a denial on a `denied` request is safe for the same reason.

*The call returns HTTP 403.* Look at `error.details.error_code` in the response body. This endpoint has one specific code, `sandbox_egress_restricted`, which comes with status 403. The Claude API's general HTTP errors can also occur, so check the code field before assuming which error you have.

*A request object has `resolution: null`.* In a `BetaSpendLimitIncreaseRequest`, the object that represents the request, `resolution` describes how the request was resolved and stays `null` for as long as it is pending. Two neighbouring fields are nullable too: `resolved_by`, which names who approved or denied the request, and `resolved_at`, a date-time string.

*`spend_summary.period_to_date_spend` is `"0"` for a member who has been active.* The field reports the member's spend so far in the current period, but it reads as `"0"` when the spend reading is temporarily unavailable.

*`period_to_date_spend` fails integer parsing.* The value is a non-negative decimal string in the minor unit of `currency` (cents for USD). Metered usage is not rounded to whole cents, so values such as `"12050.5"` appear, with up to three decimal places.